Thinking mode and default effort compare as follows across four current Claude models. Adaptive thinking means that the model decides how much to think, steered by the effort parameter.

| Model | Thinking | Default effort (Claude API) |
| :---- | :---- | :---- |
| Claude Fable 5.2 | Adaptive (always on) | `high` |
| Claude Opus 5.6 | Adaptive (always on) | `medium` |
| Claude Sonnet 5.6 | Adaptive (always on) | `medium` |
| Claude Haiku 5.5 | Adaptive | `medium` |